commit-commands is the official Claude Code plugin listed under Git workflows in the skills reference of the claude-automation-recommender skill, part of the claude-code-setup plugin. It provides two skills. The commit skill is best for creating git commits with proper messages. The commit-push-pr skill handles the full workflow of committing, pushing and making a pull request (PR).